The SAST Evaluation Tool in anthropics/claude-code-security-review reports the outcome of running the Claude Code Security Reviewer on a pull request as a JSON file, written to its output directory. The file records the success/failure status, runtime metrics, the count of security findings, and the detailed findings themselves. Each detailed finding comes with file, line, severity and description information. The tool's README gives `pr_example_repo_123.json` as an example of the output file's name.